A game developer on Claude Max has run through most of his week's allowance, much of it on Fable. He hesitates to clear his usage because he fears it will push back the day his week normally starts over, or skip the Fable part.

Neither happens. The Holiday 2026 usage promotion gives one limit reset to plans that started before December 21, 2026 at 10am PT. Using it clears both five-hour and weekly usage, and Fable's usage is included. His usual reset times don't change, so the regular weekly reset still arrives on its normal schedule. He can use the reset in **Settings > Usage** on web, desktop or mobile, as long as he does so by December 24, 2026 at 11:59pm PT.